# Troubleshooting: An AGENTS.md That Claude Code's agents-md Mod Did Not Load

These checks apply to the built-in agents-md mod in its two modes that load `AGENTS.md`, `claude-md-or-agents-md` (the default) and `claude-md-and-agents-md`.

**Does the project have its own `CLAUDE.md`?** In the default mode the `prompt.context` hook then adds nothing. It searches the instruction files it was handed and otherwise walks `$.fs.ancestors`, so even a `CLAUDE.md` that the engine loaded and later withheld counts. A successful fallback leaves no trace in the transcript. Look in the debug log for `no CLAUDE.md found; AGENTS.md loaded: <paths>`, which `$.ui.log` writes with `to: "debug"` once, and again after a move to another project root.

**Is the session on a thin client?** Its workspace files are remote, and `fs.ancestors` finds nothing there, just like the engine's own walk.

**Was a subdirectory's file already delivered or claimed?** The `Read` hook skips an `AGENTS.md` that the agent loop has already been given, that is among the context's instruction files, or that a `CLAUDE.md` in the same directory claims or imports. Delivery happens once per loop and conversation, and the count resets after a compaction or `/clear`.

**Is the read file under the project root?** Files elsewhere get nothing. The root comes live from `$.session.root()`, so `/cd`, a host's directory change and worktree moves are followed, and a moved root restarts both the delivered sets and the fallback decision. For a `~/` path, the mod reads `HOME` and `USERPROFILE` once per load to resolve it where the Read tool reads it.

**Are attachments off for the run?** On every Read, `$.env.get` checks `CLAUDE_CODE_SIMPLE` (which comes with `--bare`) and `CLAUDE_CODE_DISABLE_ATTACHMENTS`. In such runs the engine attaches nothing to a turn, and the mod attaches nothing either.